`ant beta:sessions connect <session-id> --web` does three things on launch: it starts a local server for the Console's viewer of a Claude Managed Agents session, prints a URL, and opens the browser. Passing `--no-browser` skips the last step. The URL works once and must be used within two minutes, although the tab that opened it can be reloaded. The `ant` CLI keeps the server up until Ctrl+C, and viewing the session elsewhere requires running the command again.

```sh
ant beta:sessions connect sesn_011CZkZAtmR3yMPDzynEDxu7 --web --no-browser
```